`created_at` and `expires_at` are the two time fields in the example `APIKey` object from Retrieve API Key, the Anthropic Admin API endpoint `GET /v1/organizations/api_keys/{api_key_id}` (Admin API key required). Both are JSON strings, not numbers. Each contains a date, a `T` separator, a time with fractional seconds and a trailing `Z`:

```json
{
  "created_at": "2024-10-30T23:58:27.427722Z",
  "expires_at": "2024-10-30T23:58:27.427722Z"
}
```